**Created by (Claude Tag routines)**

**Created by** names the member who set up a Claude Tag routine, a piece of scheduled work in a channel. It appears in the **View details** dialog for each routine on the **Scheduled work** tab of the Activity page, which opens for Owners of the Claude organization. The field covers routines only: Claude Tag has no per-action log of every task and who asked for it. To follow up on a single action, trace it to its source through its attribution, the identity under which the action was recorded.